**Why `$(hostname)` shows up literally in Claude Code telemetry**

A backend that lists a machine as `$(hostname)` received an unexpanded value: Claude Code sends a custom attribute from a settings file as written. To identify the remote machines that Claude Desktop SSH sessions run on, each machine needs its own name spelled out in its own managed settings file. The name goes next to keys such as `CLAUDE_CODE_ENABLE_TELEMETRY` and `OTEL_EXPORTER_OTLP_ENDPOINT` in the telemetry `env` block, as the value of `OTEL_RESOURCE_ATTRIBUTES`. For a machine called `build-7`, the entry is:

```json
"OTEL_RESOURCE_ATTRIBUTES": "host.name=build-7"
```